A security lead halted all of an agent's sessions, yet some of its work kept going. She is on the openshell-policy reference in `anthropics/claude-quickstarts`, and two properties of `agentpolicy stop` can explain it.

First, the stop is a line in one ledger file. A dispatcher (the service that admits Claude Managed Agents sessions to NVIDIA OpenShell sandboxes) reading another ledger does not see it. The command prints the ledger it wrote to, and it should be run with the dispatcher's own config; with no config it refuses to run.

Second, the stop halts only the sandboxes this host's gateway lists. Pollers on other hosts and the same agent's sessions on cloud environments are untouched, and nothing is held at the Managed Agents API. That side is handled separately, by interrupting, archiving or rotating the environment key.